Ibrahim, an operations planner, added two Google files to a Claude chat. Claude discussed the text of his warehouse manual but not its diagrams, and for his enormous inventory spreadsheet it knew only the name and details.

Both results come from how the Google Drive connector handles files that a person adds to a chat or project. Claude receives a text version of each one:

- **Google Docs** are converted to Markdown, without the images in the document.
- **Google Sheets** are converted to CSV, with every tab included.
- **Google Slides** are converted to plain text.

The manual's diagrams are images, so they were left out. The spreadsheet ran into Google's cap on exports of Docs, Sheets, and Slides, which is about 10 MB. For a file over that cap, Claude receives the file's name and details but not its content.